Rotation of a possibly exposed key is one of the steps for stopping a Claude Managed Agents (beta) agent, and it takes place at the service that issued the key. It comes after you send `user.interrupt` and, for a scheduled agent, after you pause the deployment. On Claude Models on Google Cloud (Anthropic managed), do not count revoked Google Cloud access as a substitute for these steps. The running session continues after a revocation, so it still has to be interrupted, and the key still has to be rotated.